Wrapper scripts and hooks are the customization files of a Claude Code self-hosted environment, the feature that runs cloud sessions on your own infrastructure (public beta, Team and Enterprise plans). Both kinds run as executable files on the runner host, meaning the machine where your deployed runner process executes sessions. That host is Linux or macOS.